A part-time treasurer for an online community has one free evening and far more unnamed wallets than he can research. He has to decide which ones deserve attention first.

The workbook exported by the `tres-export-3rd-party-contacts` skill, from the TRES Finance plugin for Claude Code, has a reference tab for this choice. "Address details" shows each address's detected network, its inflow and outflow transaction counts, and its USD volumes. The highest-volume counterparties are at the top, so starting from the first row means labeling the largest ones first.

The Network column helps narrow down which chain an address belongs to. It is a best-effort inference from the address format, and an "EVM" label could mean Ethereum, Polygon, Arbitrum, Base or another EVM-compatible chain. Names he works out go on the "Contacts" tab, which has the same row order.